"Building Effective Human Agent Teams (Beta)" covers team norms as part of its curriculum on Claude Academy. By the end of the course, learners should be able to identify the specific norms that help multiplayer agents support their team effectively. Multiplayer agents belong to multiplayer AI, a way of working that resembles building a human-agent team more than it resembles using an assistant for tasks.